A marketing-automation vendor has several agent environments on one Google Kubernetes Engine (GKE) cluster, installed at different times by different people. The engineer needs to learn which installs still describe their sandboxes in the format that GKE is retiring.

In self-hosted Claude Managed Agents, that format is the Agent Sandbox add-on's `v1alpha1` API, replaced by `v1beta1`. To check one environment's install of the sandbox chart, print its Helm manifest:

```bash
helm get manifest cma --namespace cma
```

In the output, find the `SandboxTemplate` object and read its API version. The command shows the release `cma` in the namespace `cma`; for every other environment, substitute its own Helm release and namespace. Migration is needed if any install shows `v1alpha1`. It is also needed if the separate check of the cluster's stored versions shows `v1alpha1`.